The error handler in a museum audio-guide builder was written for `/v1/messages`. After one service started calling `/v1/chat/completions`, the handler found nothing to read whenever a museum's account couldn't be charged.

Claude Platform OAuth linked billing (beta) reports refusals differently on that endpoint. The specific linked billing code, such as `linked_organization_spend_limit_reached`, is not sent. Instead:

- `error.type` is `invalid_request_error`.
- `error.code` holds the error type, for example `billing_error`.
- The request ID is in the `x-request-id` header.

Match on the HTTP status and `error.code`. That narrows the cause without settling it: the two `402` errors look alike on this endpoint, and so do the `403` errors. Work through the causes of every error that fits the status. One exception applies: a `401` for an access token keeps the `/v1/messages` form and the `request-id` header.